`gen_ai.usage.reasoning.output_tokens` is an `int` attribute on the `anthropic.messages.create` OpenTelemetry span, which the Claude API and the Anthropic SDK emit for a Messages API request. It counts the thinking tokens, and those tokens are part of the output tokens. The attribute is absent when thinking tokens aren't counted separately from the other output tokens, for example on a model whose responses don't have details for the output tokens.